A monthly adoption chart at a furniture manufacturer counts employee conversations with Claude, and its line stepped upward in October with no training push behind it. The developer behind the chart pulls chats from the company's Claude Enterprise organization through the Compliance API and changed nothing in the script.

One change could account for it. On October 8, 2026, the Compliance API chat endpoints began also returning chats from the unified Claude experience, in beta for Claude Enterprise organizations. Access came with the existing Compliance Access Key, so no new credential was involved.

The developer annotates the chart at that date, because counts before and after may cover different sets of chats. The script keeps calling the same chat endpoints with the same key.